A developer maintaining one of Claude Code's built-in plugins has two things to record: that something happened, and that a feature was used. She also needs to know what her `await` waits for.

Claude Code's `telemetry` mod gives her one call for each:

```
$.telemetry.log({ event, props })
$.telemetry.mark({ feature, kind, reason?, props? })
```

The first queues one event as one first-party analytics row named `tengu_plugin_<event>`. The second marks one use of a feature the way the CLI's own feature events do, producing `tengu_feature_<kind>` with a `feature_name` and the mark's properties beside it. In `mark`, `reason` and `props` are the fields shown as optional.

Both calls resolve once the row is queued. Rows leave later in batches, so a resolved promise tells her the row is waiting, not that it has been delivered.